**SPIRE's tokens are short-lived. If I fetch them in my own code without a sidecar, how do I avoid sending Anthropic an expired one?**

Pass the Anthropic SDK a token provider, meaning a function that fetches a fresh JWT-SVID (the SPIFFE identity token) from the SPIRE Agent socket. The SDK calls your provider before each token exchange, so the workload always presents an unexpired SVID when it obtains a Claude API access token.

The provider relies on a SPIFFE Workload API client library in your application's language. Python has py-spiffe and Go has go-spiffe, both mature.

Every Anthropic SDK language accepts a token provider except Java. In Java, use a JWT-SVID file, such as the one that spiffe-helper maintains, and set `ANTHROPIC_IDENTITY_TOKEN_FILE` to its path.